Logging out of all active Claude sessions begins with signing in at claude.ai, so the procedure is out of reach if you are unable to get into your account. In that situation, go to the Claude Help Center. Every page there has a message icon in the bottom right, and clicking it puts you in contact with the Support team.